**Change one thing: four edits that break a Claude Managed Agents stream loop in Go**

This loop follows one turn of a Claude Managed Agents session with the Go SDK (beta, under `client.Beta`). `sendUserMessage` and `confirm` are your own wrappers around `client.Beta.Sessions.Events.Send`, and `approve` is your own yes-or-no check.

```go
stream := client.Beta.Sessions.Events.StreamEvents(ctx, session.ID, anthropic.BetaSessionEventStreamParams{})
defer stream.Close()
sendUserMessage()

events:
for stream.Next() {
    current := stream.Current()
    if current.EvaluatedPermission == anthropic.BetaManagedAgentsAgentEvaluatedPermissionAsk {
        confirm(current.ID, approve(current))
    }
    switch event := current.AsAny().(type) {
    case anthropic.BetaManagedAgentsSessionStatusIdleEvent:
        if event.StopReason.Type != "requires_action" {
            break events
        }
    case anthropic.BetaManagedAgentsSessionStatusTerminatedEvent:
        break events
    }
}
if err := stream.Err(); err != nil {
    panic(err)
}
```

**Edit 1: move `sendUserMessage()` to the top.** The server-sent events (SSE) stream carries only what happens once it is open. Whatever the session emits between the send and the `StreamEvents` call is not delivered on this stream.

**Edit 2: drop the last three lines.** The stream is used through four methods. `Next()` moves to the following event, `Current()` hands it over, `Close()` is deferred as soon as the stream exists, and `Err()` reports a failure after the loop. With `Err()` gone, a failed stream passes for a finished one.

**Edit 3: call `confirm` only when `approve` returns true.** A tool call marked `ask` has paused for your decision, and a refusal is a decision that must be transmitted. Each `ask` gets an `OfUserToolConfirmation` event through `Events.Send`. Allow and deny are the same event with a different `Result`.

**Edit 4: shorten `break events` to `break`.** In Go, a bare `break` inside a `switch` leaves the `switch` alone. The `events:` label names the `for stream.Next()` loop so that both exits reach it: the terminated event always leaves, and the idle event leaves only if `StopReason.Type` is something other than `"requires_action"`.